**Two modules for a TypeScript desktop driver that overrides `execute`**

The class you extend and the types for an `execute` override come from separate modules in the Claude TypeScript SDK. The beta computer toolset class lives with the toolset helpers, while the override's parameter types live in `@anthropic-ai/sdk/resources/beta`:

```typescript
import { BetaAbstractComputerToolset20260801 } from "@anthropic-ai/sdk/helpers/beta/toolsets";
import type {
  BetaComputerMemberName,
  BetaComputerMemberInput
} from "@anthropic-ai/sdk/resources/beta";
```

Annotate `name` with `BetaComputerMemberName` and `input` with `BetaComputerMemberInput`.